**Q: I'd like my RAG chunks to hold whole sentences rather than a set number of characters. How would I code that in Python?**

Use sentence-based chunking. Here is the function from the Claude Academy course "Claude with Amazon Bedrock":

```python
import re

def chunk_by_sentence(text, max_sentences_per_chunk=5, overlap_sentences=1):
    sentences = re.split(r"(?<=[.!?])\s+", text)
    chunks = []
    start_idx = 0
    
    while start_idx < len(sentences):
        end_idx = min(start_idx + max_sentences_per_chunk, len(sentences))
        current_chunk = sentences[start_idx:end_idx]
        chunks.append(" ".join(current_chunk))
        
        start_idx += max_sentences_per_chunk - overlap_sentences
        
        if start_idx < 0:
            start_idx = 0
    
    return chunks
```

The regex splits on whitespace that follows a period, exclamation mark or question mark. Up to `max_sentences_per_chunk` sentences (5 by default) are joined with spaces into one chunk. Then `start_idx` advances by `max_sentences_per_chunk - overlap_sentences`, which is 4 with the defaults, so consecutive chunks share a sentence. Code or technical documents that use periods in unexpected ways can trip it up.